**Sessions dying before they initialize on self-hosted Claude Code runners**

*I'm new to running this. Sometimes sessions fail right at the start, before anything happens. Is there an alert for that?*

`ClaudeRunnerInitErrorsHigh` is the sample Prometheus rule for it. It applies to runners, which execute Claude Code cloud sessions on your hosts in a self-hosted environment (public beta on Team and Enterprise plans). The warning fires when a namespace records more than 3 init errors over 10 minutes and that holds for 5 minutes:

```yaml
- alert: ClaudeRunnerInitErrorsHigh
  expr: sum by (namespace) (increase(claude_code_self_hosted_runner_session_init_errors_total[10m])) > 3
  for: 5m
  labels: {severity: warning}
  annotations:
    summary: "Sessions are failing before init (checkout hook / git / token / pre-init crash)"
```

When it fires, the causes to consider are the checkout hook, git, a token, or a crash before init. Tune the `3` to your fleet size.